**Error codes `-32602` and `-32603` (MCP Skills extension)**

JSON-RPC error `-32602` (Invalid params) is what a server returns under the MCP Skills extension (`io.modelcontextprotocol/skills`) for an unknown skill, an unknown file or an invalid directory URI. JSON-RPC error `-32603` (Internal error) signals an internal server failure. The first code points to the URI in the request, and the second points to the server itself.